The request's image limits in the Claude Messages API apply to tool images as well. With the MCP connector (beta), header `mcp-client-2026-11-21`, a conversation continues by returning the assistant message unchanged, and that message may hold images in `mcp_tool_result` blocks produced by Model Context Protocol (MCP) tools. Each of those images you send back is counted toward the limits of the request that carries it.